"Virtual Agent Campaign Web and Mobile Wrapper", a use case in the partner-built Zoom plugin for Claude (repository anthropics/knowledge-work-plugins), defines a skill chain, which is the ordered list of plugin skills to go through. The chain has four steps:

1. virtual-agent
2. virtual-agent/web
3. virtual-agent/android or virtual-agent/ios
4. contact-center

The third step is a choice between the Android skill and the iOS skill, and contact-center comes last.